`axt-verify events FILE` checks events you already hold against the Access Transparency transparency log (beta), and it has no later run in which to settle a pending event, meaning one whose index is beyond the latest published checkpoint. It waits up to a minute for a covering checkpoint to be published. If none arrives, it reports the event as not yet covered and ends with exit status `3`, and you run it again later. When the same event is not yet covered on two runs at least a day apart, treat it as a verification failure and escalate as for exit status `1`.